A tools engineer wants to write his own line of UI above the Claude Code prompt and needs a small example of when to read data and when to draw. Token Weather, the mod in anthropics/claude-code-playground that forecasts context-window use, does the job with three hooks, the points where a mod's code runs:

- `session.start` takes a first reading, which lets the band appear before the first turn.
- `turn.complete` takes another reading after each main-loop turn. Turns run by subagents are skipped.
- `ui.render` with `{component: "AbovePrompt"}` draws the band as one line.

Two hooks gather the figures and one displays them. Because readings come at session start and at the end of main-loop turns, the band updates once per turn and not while a turn is running.